For signing and encrypting sessions in a Zoom App, the partner-built Zoom plugin for Claude recommends a dedicated secret. Its Zoom Apps SDK reference, in the knowledge-work-plugins repository, describes where the value comes from with the words "Generate and manage in your own secret manager". The key is recommended rather than required, and it appears in the `.env` key list as `SESSION_SECRET`.